Customizing how Go code talks HTTP to the Claude API falls into two jobs, and the Anthropic Go SDK assigns an option to each. If the goal is to add middleware to requests, reach for `option.WithMiddleware`. If the goal is to stop using the SDK's default `http.Client` and supply a different one, such as `&http.Client{}`, the function is `option.WithHTTPClient`. Both live in `github.com/anthropics/anthropic-sdk-go/v2/option`.

```go
import "github.com/anthropics/anthropic-sdk-go/v2/option"
```